**A config file I inherited pins Claude Sonnet 4. Logic says I step up one version to Sonnet 4.5, correct?**

Anthropic's recommendation was a different model: Claude Sonnet 4.6. On April 14, 2026, it announced the deprecation of Claude Sonnet 4 (`claude-sonnet-4-20250514`) and scheduled the model's retirement from the Claude API for June 15, 2026, naming Claude Sonnet 4.6 as the migration target. Long prompts add another reason to pick it. The 1M token context window beta was retired for both Claude Sonnet 4 and Claude Sonnet 4.5 on April 30, 2026, whereas Claude Sonnet 4.6 included the 1M window at standard pricing with no beta header required.